A budget owner at an insurance brokerage is planning next year's AI spending. Her company has an existing spending commitment with Anthropic and some credits, and it plans to link its directly billed Claude Platform organization to a new agent platform. She needs to know which funds will cover what.

Under Runlayer's linked billing, which is in beta, Anthropic bills the Claude usage that happens in Runlayer, the Claude-powered AI security and enablement platform. She can pay for that usage with an existing Anthropic commitment, or pay as you go. Two limits shape her plan. Some credits can't be used under linked billing, so she should not assume her credits will cover the usage. Any subscription that Runlayer charges is billed separately, so it needs its own budget line apart from the Anthropic bill.